Sometimes a formal vote leaves a question open in a Model Context Protocol (MCP) working group. Quorum, set at 50% of active WG Members, may not be reached, the proposal may not pass, or the result may be contested. Any of those outcomes requires the group's Lead to take the matter to Core Maintainers. That handoff is the last of the working group's three decision steps and is named escalation.